**Briefing: Administrative Functions of Pushwoosh ManyMoney**

**Subject.** Pushwoosh ManyMoney, a plugin in the Claude marketplace, does more than campaign work. It also manages Pushwoosh apps, API tokens, access and integrations. This briefing matches those areas to the tool names that the plugin lists.

**Apps.** Two creation tools name applications: `create_application` and `create_application_group`.

**API tokens.** The listed creation tool for tokens is `create_api_token`.

**Access.** The account-related creation tools are `create_account_group` and `create_account_invite`.

**Integrations.** The listing gives Stripe, Meta, Segment and Shopify as examples of integrations that the plugin manages. Among its connection tools, `connect_stripe_integration` names Stripe, while `connect_meta_integration` and `connect_meta_ad_accounts` name Meta. A fourth connection tool, `connect_legacy_email_template`, has a legacy email template as its object.

**Other creation tools.** The create family extends past account and app administration. It also contains `create_campaign`, `create_cloud_page`, `create_dashboard` and `create_dashboard_widget`.

**Authority.** The listing says that each action is carried out under the Pushwoosh permissions of the person using the plugin. That statement covers every action, so it applies to creating a token or an account invite as much as to campaign work.